# Questions and answers: reviewing a Zoom Meeting SDK Linux bot

These answers reflect the Meeting SDK Linux scenarios guide in the partner-built Zoom plugin of Anthropic's knowledge-work-plugins repository.

**How does a transcription bot receive meeting audio?**
It subclasses `IZoomSDKAudioRawDataDelegate`, which produces a delegate object whose callback receives the audio, and registers an instance through the audio raw data helper. The overridden `onMixedAudioRawDataReceived` method takes an `AudioRawData*` and forwards the PCM data to the transcription service, reading it with `GetBuffer()` and `GetBufferLen()`.

```cpp
class TranscriptionAudioDelegate : public IZoomSDKAudioRawDataDelegate {
    void onMixedAudioRawDataReceived(AudioRawData* data) override {
        // Send PCM data to transcription service
        sendToTranscriptionAPI(data->GetBuffer(), data->GetBufferLen());
    }
};

auto* audio_helper = GetAudioRawdataHelper();
audio_helper->subscribe(new TranscriptionAudioDelegate());
```

**What does a recording bot do differently?**
Its goal is a meeting recording with audio and video in sync. After joining and calling StartRawRecording, it subscribes to both media types. Video is saved in YUV420 format to `video.yuv`, audio is saved as PCM to `audio.pcm`, and FFmpeg combines the pair into `output.mp4`.

**Which habits should a reviewer look for?**
The guide names four resilience patterns:

1. Every `XXX()` call is preceded by its `CanXXX()` check.
2. Fallback authentication methods exist, moving from an OBF token to a ZAK token to password-only.
3. Capabilities are detected, not assumed.
4. Error codes are used to adapt the bot's behavior.

**What does the first pattern look like in practice?**
`StartRawRecording()` is paired with `CanStartRawRecording()`, and the start call runs only when the check returns `SDKERR_SUCCESS`.